A morning news-digest service shares one request builder across all its agents. The builder attaches the same beta headers everywhere and forces a specific tool on the first turn. The new web-reading agent on `claude-sonnet-5` fails immediately.

That agent uses the Claude API's browser use tool, declared as one `browser_toolset_20260801` entry in `tools`. A request containing it returns `invalid_request_error` in each of these cases, none of which client toolsets (tool groups the application executes) support:

- It sends the `fine-grained-tool-streaming-2025-05-14` beta header.
- Its `tool_choice` is of type `tool` and names `browser` or a member, such as `navigate`.
- It includes a second browser toolset entry, or another tool named `browser`.

The developer should drop the header and the forced choice for this agent, keep a single entry, and rename any custom `browser` tool. Streaming still works: each member's `input` arrives as one complete `input_json_delta`.